**I've always started Claude's reply for it to force a multiple-choice letter, and I thought that worked on every model. Now I get a 400. Why?**

That technique is called prefill, and not every model in the Claude API supports it. Prefill means that the last entry in `messages` has the `assistant` role. The response then continues immediately from that content, which lets you constrain part of what the model says:

```json
[
  {"role": "user", "content": "What's the Greek name for Sun? (A) Sol (B) Helios (C) Sun"},
  {"role": "assistant", "content": "The best answer is ("}
]
```

On a model that supports prefill, the output picks up right after the open parenthesis. On a model that doesn't support it, creating a message that ends with a partial `assistant` response returns a 400 error, so check whether the model you are calling supports prefill.